**Q: We'd like narrow firewall rules. Which of Anthropic's outbound ranges do webhooks come from, and is it the same for file downloads?**

They overlap only in part. Webhooks from Anthropic can arrive from `160.79.104.0/21` or `153.61.216.0/21`. That same pair applies to Git hosts, connectors, inference hooks, encryption key services, identity federation, OpenTelemetry trace deliveries, and Claude Tag's connected services.

File downloads use `160.79.104.0/21` or `153.61.208.0/21`. Each traffic type can come from either of its two ranges, so allow both. Not every kind of traffic appears in this breakdown. On Claude Platform on AWS, OpenTelemetry trace deliveries come from other addresses that can change, and some calls there and on some other clouds and regions use unlisted addresses.